**Path names versus orchestration patterns in the Zoom plugin**

Someone looking for orchestration patterns in the rest-api skill of the Zoom plugin, a partner-built Claude plugin in anthropics/knowledge-work-plugins, should turn to its `examples/` folder. Those examples are not the canonical place to take path names from. Discovering which Zoom Scheduler API endpoints exist, and keeping an inventory of them, is the job that the skill's Scheduler reference file, `references/scheduler.md`, claims for itself.